Any authenticated principal who obtained someone else's session ID could hijack that session on the Model Context Protocol (MCP) Python SDK's stateful session manager, which looked only at `Mcp-Session-Id` when routing and never compared the caller with the session's creator. Checking `(id, auth_context)` on each call is thus sound practice whether the ID is a session ID or an explicit handle passed in tool arguments. SEP-2567, created on 2026-03-11, cited this case to show that session IDs already acted as capabilities.